# Troubleshooting: a remote control machine drops out of a Claude Science chat

Remote control connects a server, lab machine or cluster to Claude Science through a command run on that machine. These entries cover lost connections and repeated permission requests.

**The connection ended when the terminal closed.** A Linux machine stays connected without the terminal if you answer yes when setup asks to keep it running. On a Mac or WSL, the terminal must stay open.

**The machine restarted.** You need to allow it again. On a Mac or WSL, also run the remote control command again.

**The machine slept or went offline.** It can reconnect to the chat by itself, even days later, until you disconnect it.

**The machine needs allowing again with no restart.** Permission lapses when the chat hasn't used the machine for three days, or for one day if the machine runs Claude Code 2.1.358 or earlier. When several of your chats are connected to it, the period can be as little as four hours.

**A new chat asks for the wrong machine.** Claude asks to use the machine you used last. Select **Allow** to accept it, or connect a different one from **Add compute**. **Remote compute** at claude.ai/science shows your machines and the steps to disconnect one from all chats.

**The chat was moved from the Claude Science app.** Ask Claude for the machine by name, then select **Allow**. In most moved chats, the machine replaces your own computer and you can't switch back. If the machine doesn't connect, or you want both, start a new chat in the same project.